# Troubleshooting: members on claude.ai still have the old version of your organization's plugin

**Applies to:** Team and Enterprise organizations that roll out their own plugin from a Git repository through organization settings on claude.ai. The repository is added there as a marketplace, and organization sync is what reads it.

**Symptom:** The team shipped a new version, but people in chat and Cowork see the previous behavior.

**Cause 1: the release was only a tag.** Organization sync ignores Git tags. Tagging a commit delivers nothing to members unless the new version is also on the default branch. Merge the change there.

**Cause 2: nothing triggered a sync.** A marketplace syncs when an Owner selects **Re-sync**, or when a push lands on the default branch while **Sync automatically** is on. Waiting overnight doesn't help, because there is no scheduled sync. If **Sync automatically** was off at the time of the push, ask an Owner to sync by hand:

- Open **Organization settings > Plugins & skills > Marketplaces**. Where organization settings show **Policy** as a page of its own, the place to go is **Marketplaces**.
- In the marketplace's row, open the menu and choose **Re-sync**. Some menus show **Check for updates** instead, and that is the one to choose.

**Cause 3: the manual sync met a wait message.** **You synced recently** means the Owner has to hold off. The message states a number of seconds. After that many have passed, choosing **Re-sync** or **Check for updates** again is the fix.

**Different route:** Developers whose copy comes from Claude Code managed settings aren't updated by this sync. Their copy follows the marketplace's auto-update setting in Claude Code.